`client.beta.deployments.run(id)`, or `POST /v1/deployments/{deployment_id}/run`, starts a manual run of a scheduled deployment in Claude Managed Agents (beta). It creates a session immediately and writes a deployment run record with `trigger_context.type: "manual"`. The call is meant for testing a deployment before committing to its cron schedule, and it works even while the deployment is paused. In the Python SDK:

```python
client.beta.deployments.run(deployment.id)
```